**"Anthropic Claude models on Agent Platform": regions and retirement dates in one place**

"Anthropic Claude models on Agent Platform" is a Google Cloud page that answers two questions about Claude Models on Google Cloud (Google managed): which models a region offers, and what a model's current retirement date is. Both need checking, because availability differs by region and Google sets lifecycle dates that can differ from the Claude API schedule. For the regional question alone, searching "Claude" in Model Garden is an alternative.